**Returning to the default model mid-session, and losing auto mode**

To move a running Claude Agent SDK session onto Claude Code's default model, call the model setter with nothing in the parentheses. That call does not restore the model named in your options; to go back to that one, pass its name. Watch the mode as well, since a session in auto mode drops to `default` mode whenever auto mode lacks support for the model it switches to. The setter is `set_model()` on Python's `ClaudeSDKClient` and `setModel()` on the object TypeScript's `query()` returns, for sessions using streaming input.

```python
# client is a ClaudeSDKClient
await client.set_model()                   # Claude Code's default model
await client.set_model("claude-sonnet-5")  # a specific model
```